`client.messages.create` is the Python SDK call behind each sub-agent request in the Claude Cookbook recipe "Using Haiku as a sub-agent" (March 13, 2024). The recipe passes three arguments: `model=MODEL_NAME`, where the constant is `"claude-haiku-5-5"` for Claude Haiku 5.5; `max_tokens=2048`; and `messages`, the list holding one user message with a PDF's page images and the extraction prompt.

```python
from anthropic import Anthropic

client = Anthropic()
MODEL_NAME = "claude-haiku-5-5"

response = client.messages.create(model=MODEL_NAME, max_tokens=2048, messages=messages)
```